**One page or two for simultaneous problems**

When two problems serious enough to page appear together, the number of pages depends on whether they share a cause. If correlation (triage step 3b) shows a single cause, Anthropic's On-Call Kit calls for one page that mentions both symptoms. Otherwise each finding is paged separately and each gets its own `paging-log.md` entry. The kit's ONCALL.md policy sets this out under the heading "Two page-severity findings at once".